Sessions keep state, and their transcripts remain until you delete them. That is how the beta Claude Managed Agents feature treats session data, and the feature is classed as not eligible for Zero Data Retention (ZDR). Self-hosting the sandbox does not by itself meet the exception, which has two parts: the Managed Agents setup is self-hosted, and it falls under Legacy ZDR.